`/diff`, typed in a thread of a Cowork project, shows what Claude changed in the project's folders. A related notice, **Updated project memory**, appears in the thread when Claude adds to the index of the project's memory or changes it there, and selecting the notice shows what changed. Both require an organization that deploys Claude Desktop with its own model provider and has turned on the project coordinator.

```
/diff
```